**Q: After my specific handlers, I want a fallback for any remaining Claude API error. What parent types do the different SDKs offer?**

Each Anthropic SDK has one or two base classes that the status-specific exceptions fall back to:

- **TypeScript:** `APIError`
- **Python and Ruby:** `APIError` and `APIStatusError`
- **PHP:** `APIStatusException` and `APIException`
- **Java:** `AnthropicServiceException`
- **C#:** `AnthropicApiException`

TypeScript has no `APIStatusError`, even though it shares the per-status names such as `NotFoundError` and `RateLimitError` with Python. A TypeScript fallback therefore tests `instanceof Anthropic.APIError`. Put the base class after the more specific clauses, and don't make it your only handler, because a lone broad catch discards the per-status information.